**The design system page and how Claude reads it**

A design system in Claude is an artifact: a page that holds a company's design decisions in a form both people and software can reuse. The feature is in beta on Pro, Max, Ultra, Team and Enterprise plans. The page is where a team reviews and edits the system and where it leaves instructions for Claude.

Editing happens in two places. The overview text, token values, notes, fonts and assets can be changed directly on the page, and values, overview text and notes save as you go. Larger work, such as adding a theme or changing a component's code, is requested from Claude in the conversation beside the page.

The instructions are called usage notes. A usage note is attached to a color, a type style or a component, and it says how to use that item and when not to. Claude reads a component's note before building with the component. For the same reason, a color or component that Claude repeatedly misuses is corrected by writing the rule into its usage note.

Claude doesn't read the whole system for every request. It begins with the overview, then reads only the parts that the task needs. The overview is therefore read on each request, while other parts are read when the work calls for them.

Which design system gets read depends on the organization's setup. A default design system is used without asking. Where design systems exist but none is the default, Claude asks which one to use.